A client of a speechwriting service leaves, and the developer's teardown checklist has a single line: remove the client's record on Claude Platform. The assumption is that uploaded drafts and bulk-job output vanish with it.

They don't. The record is a user profile, and `DELETE /v1/user_profiles/{id}` in the Claude API removes the profile together with the details the developer supplied for it, including `name`, `external_user_details`, and `metadata`. Workspaces remain, and so does the data stored in them, such as files and message batch results. The uploaded drafts and batch output therefore need their own lines on the checklist if they are supposed to go.

One more thing outlasts the delete: Anthropic keeps its trust and safety records about that user profile ID. The delete itself can't be reversed.